**Q: What if my problem is with the person in charge? I disagree with how my MCP Working Group Lead decided something.**

That goes to a Core Maintainer first and a Lead Maintainer second, with a timeline of 7 business days. The escalation matrix in SEP-2148, the Model Context Protocol's Contributor Ladder created 2026-01-15, sets the same route and timeline for a disagreement with an Interest Group (IG) Facilitator or with a Maintainer's decision.

A Core Maintainer disagreement is handled differently. It goes to the Lead Maintainer, has no second escalation, and carries a timeline of 10 business days.